**Q: I run Claude 4.6 models on UI automation with retries. My hunch is that medium effort gets me nearly everything high does. Does Anthropic's data agree?**

It does. In tests of end-to-end UI automation tasks reported in its May 13, 2026 article "Best practices for computer and browser use with Claude," Anthropic called medium thinking effort the sweet spot for Claude 4.6 models. Medium reached close to the highest task success rate with roughly half the output tokens of high, and performance somewhat plateaued beyond it.

Retries strengthen your case, because medium and high converged to the same success rate when tasks were retried. Anthropic's reading was that high may help on a difficult task's first try, while medium may get there as reliably, at lower cost, over multiple attempts.